**`use_bedrock`, `use_vertex` and `use_foundry` with a model gateway**

In the Claude Security GitHub Action, `use_bedrock`, `use_vertex` and `use_foundry` can be added to `model_base_url` when a model gateway speaks another protocol. `use_bedrock: "true"` goes with `aws_region`. `use_vertex: "true"` goes with `vertex_project_id` and `vertex_region`, and for Google Cloud the URL ends in `/v1`. The third option is `use_foundry: "true"`. A gateway for Google Cloud needs `model_auth_token`. With another provider and no key, your provider's credential goes to the gateway.

```yaml
        with:
          model_base_url: https://{your-gateway}
          model_auth_token: ${{ secrets.MODEL_GATEWAY_KEY }}
          use_foundry: "true"
```